A self-set spend limit, once reached, makes Claude API requests return HTTP 400 with the error type `invalid_request_error`. The error message states when access resumes, and raising or removing the limit restores access sooner. One exception applies: limits on the Claude Code workspace are checked separately, so Claude Code requests that go over that workspace's limit can instead receive a 429 carrying a `retry-after` header.